An IT team at a game studio has onboarding scripts that invite new hires, set up workspaces, and review API keys for the company's Claude organization. Every call goes through a beta namespace, and a reviewer keeps asking whether a stable path exists.

One does. As of September 30, 2026, these Admin API methods are out of beta in the Claude SDKs and the `ant` CLI: organization info, members, invites, workspaces, API keys, rate limits, service accounts, workload identity federation, customer-managed encryption keys, and compliance settings. The Admin API is the part of Claude Platform that manages the organization itself.

In an SDK release that includes the change (Python SDK 1.10.0, for example), call the methods under `client.organization`. On the command line, `ant` 1.37.0 offers `ant organization`. Those releases also keep `client.beta.organization` and `ant beta:organization`, so the studio can move its scripts over one at a time.